"Progression & coherence context" is a callout in the teacher guide generated by the `k12-check-for-understanding` skill, which lives in Anthropic's `anthropics/k12-teacher-skills` repository. It runs 2–3 sentences and covers three things: the prerequisite understanding the check assumes, what makes the standard's demand distinctive at this grade, and how that decides whether a student's response routes to prior-grade or on-grade work. Its opening markup is:

```html
<div class="progression-ctx">
  <strong>Progression &amp; coherence context</strong>
```